`ANTHROPIC_BASE_URL` and `ANTHROPIC_AUTH_TOKEN` point Claude Code at an LLM gateway, the proxy your organization runs before the model provider, and authenticate it there. In Bash or Zsh:

```bash
export ANTHROPIC_BASE_URL=https://llm-gateway.example.com
export ANTHROPIC_AUTH_TOKEN=sk-gateway-key
```

In PowerShell:

```powershell
$env:ANTHROPIC_BASE_URL = "https://llm-gateway.example.com"
$env:ANTHROPIC_AUTH_TOKEN = "sk-gateway-key"
```

Replace both placeholder values with the ones from your gateway team. If the credential is an API key, write `ANTHROPIC_API_KEY` where the commands have `ANTHROPIC_AUTH_TOKEN`.